**My `pg_dump` is newer than the database server**

*Question:* Our self-hosted Claude Managed Agents runs on Kubernetes with a version 16 database server, and my laptop has `pg_dump` 17. Newer ought to be safe for the pre-upgrade backup, no?

*Answer:* Don't count on it. The requirement is a matching major version, and with a mismatch the restore can fail. For a version 16 server, install `pg_dump` 16 on the machine that runs the upgrade. The database server itself is version 16 or later, so check which major version yours is and match it.

Before you upgrade, test that `pg_dump` can reach the database. In a default install, the password is stored in the Kubernetes Secret named `cma-server-db`.